**The `mcp-client` header family at a glance**

`mcp-client-2025-11-20`, `mcp-client-2026-09-15` and `mcp-client-2026-11-21` each switch on a different version of the MCP connector, the beta Messages API feature that reaches remote Model Context Protocol (MCP) servers with no separate MCP client. A request should send a single one of the three, chosen from those its platform accepts. The newest has a strict rule attached: if `mcp-client-2026-11-21` travels with another `mcp-client` header, the API answers with a 400 error.